"Don't Use CSS Hacks as a Primary Strategy" is a heading in the Component View UI customization reference of the Zoom plugin for Claude, a partner-built plugin in anthropics/knowledge-work-plugins. The reference concedes that CSS selectors can sometimes hide elements of the Zoom Meeting SDK interface, then lists three drawbacks: the approach is fragile, it can break accessibility or flow, and it may violate intended product behavior. Its instruction is "Use official knobs first."